**Writing a demo exchange for "I want a quote" in my Claude insurance chatbot prompt. My draft reply names a monthly price. Good or bad?**

Anthropic's Python Acme Insurance example takes a different route. Its fifth sample conversation gives no price. The assistant asks four numbered questions and explains that the quoting tool will run once the customer answers:

```text
<example 5>
H: I'd like to get a quote for my car insurance.

A: Certainly! I'd be happy to help you get a quote for your car insurance.
To provide you with an accurate quote, I'll need to collect some information about your vehicle and the primary driver.
Let's start with the basics:

1. What is the make and model of your vehicle?
2. What year was it manufactured?
3. Approximately how many miles have you driven?
4. What is the age of the primary driver?

Once you provide this information, I'll use our quoting tool to generate a personalized insurance quote for you.
</example 5>
```

Those answers line up with the inputs the example's quote tool requires: make, model, year, mileage and driver age. Rewrite your draft so it gathers details first.